Under **Advanced** in the **Traces** section of a Claude OpenTelemetry destination sits the optional **Traces endpoint URL**. It holds the complete address of your observability platform's traces endpoint, for instance `https://gateway.example.com/custom/traces`. Fill it in when the platform receives traces somewhere other than the **OTLP endpoint URL** followed by `/v1/traces`. One constraint applies: its host has to match the host of the **OTLP endpoint URL**.